Private matter files are outside the search, and editing or uploading documents is not possible, when Claude uses Paxton's legal research connector. A user who wants a document changed or uploaded cannot do it through this connector, because its job is limited to searching legal sources. Paxton sums up the restriction by describing Paxton Legal Research as read-only.